Third-party integrations, beta features, and flagged content and legal holds all appear among the exclusions from HIPAA readiness, Anthropic's arrangement for processing protected health information (PHI) on the Claude API. Third-party integrations means data processed by external tools or services connected to your application. Beta features carry an exception: they are generally not covered under the Business Associate Agreement (BAA), unless the feature eligibility table explicitly lists them as eligible.